A freelance developer named Tomasz has been given three credentials for a client's Zoom app and asked to start a small service that streams meeting speech as text. He is unsure which package to import and where each credential goes.

The Zoom plugin for Claude (partner-built, in anthropics/knowledge-work-plugins) answers this in the RTMS example of its AI Companion Integration guide. RTMS is the SDK the guide uses for live transcript streaming. The example imports `RTMSClient` from `@zoom/rtms` and passes the constructor three options, each taken from an environment variable:

```javascript
import { RTMSClient } from "@zoom/rtms";

const client = new RTMSClient({
  clientId: process.env.ZOOM_CLIENT_ID,
  clientSecret: process.env.ZOOM_CLIENT_SECRET,
  secretToken: process.env.ZOOM_SECRET_TOKEN
});
```

Tomasz sets `ZOOM_CLIENT_ID`, `ZOOM_CLIENT_SECRET` and `ZOOM_SECRET_TOKEN` on his server before starting it. The guide also notes that RTMS access requires Zoom's approval.